**Q: Those hex codes inside `var()` in the widget CSS only matter when the host doesn't send its own colors, right?**

Right. In the `build-mcp-app` skill of Anthropic's `mcp-server-dev` plugin, the function `applyHostStyleVariables`, taken from the ext-apps bundle via `globalThis.ExtApps`, writes the host's `--color-*`, `--font-*` and `--border-radius-*` tokens onto `:root` of the MCP-app widget. The widget's stylesheet reads those tokens, and the hex values given as the second argument of `var()` are fallbacks for hosts that don't supply them:

```css
:root {
  --ink:  var(--color-text-primary,   #0f1111);
  --sub:  var(--color-text-secondary, #5a6270);
  --line: var(--color-border-default, #e3e6ea);
}
```

Here `#0f1111` is the fallback for `--color-text-primary`.